When Claude refuses an automatic sign-in to an MCP server reached through an MCP tunnel, check where the authorization server is published. The hostnames in `issuer` and in `token_endpoint` each have to belong to the tunnel domain of the connector, so moving only one of them onto the tunnel is not enough. This same-tunnel rule belongs to auto-connect, Claude's name for Enterprise Managed Auth, which is available on Claude Team and Enterprise plans and connects an organization's users without sending each one through OAuth consent.